Darnell is building an internal form where team leads at his agency request Workspace access for new hires. He needs a dropdown of access levels, and a colleague from finance has asked him to include a billing option.

The form will submit to the Claude API's Create Workspace Member endpoint, a beta organization endpoint at `POST /v1/organizations/workspaces/{workspace_id}/members`. Its `workspace_role` body parameter has the type `BetaNoBillingWorkspaceRole` and accepts four values:

- `"workspace_admin"`
- `"workspace_developer"`
- `"workspace_restricted_developer"`
- `"workspace_user"`

The role cannot be `workspace_billing`, as the type's name suggests. Darnell therefore builds the dropdown from those four strings, exactly as spelled, and tells finance that this request cannot grant the billing role. Each submission sends the selected value along with the new hire's `user_id`.